A developer running a recipe-suggestion service in Java noticed that brief network hiccups sometimes broke calls to Claude, so she planned to wrap every `client.messages().create(params)` call in a loop that tries three times. Before writing it, she should know that the Anthropic Java SDK already does this. By default it retries certain failed requests up to two times, which makes three attempts in all: the original call plus two more.

No setup is needed to get that behavior. Covered failures include connection errors, timeouts, 408, 409, 429 and 5xx responses. Her own three-try loop would sit on top of the SDK's attempts, so one stubborn failure could produce up to nine requests. If two retries are too few, the client builder's `maxRetries` method sets a different count.